Two developers building a gardening-advice app on Claude in Microsoft Foundry are debugging odd answers and want to record requests and responses. One wonders where the setting lives, and whether switching it on hands their prompts to Microsoft or Anthropic.

Azure's logging services for Claude in Microsoft Foundry are configured within the customer's own Azure subscription, so that is where the team sets them up. Enabling logging does not give Microsoft or Anthropic access to the team's content beyond what is necessary for billing and service operation.

With that settled, the developers enable logging in their subscription and use Azure Log Analytics, the Azure tool for querying and analyzing request/response logs, to look at the exchanges that produced the odd gardening answers. Anthropic recommends logging activity on at least a 30-day rolling basis.